**The `MessageCreateParams`, `InputSchema` and `Model` aliases in C# tool runner code**

`MessageCreateParams`, `InputSchema` and `Model` can be set up as `using` aliases in a program built on the Claude C# SDK's tool runner, the beta helper that runs tools when Claude calls them. In the header below, the first two resolve to types in `Anthropic.Models.Beta.Messages`. The third points somewhere else, to `Anthropic.Models.Messages.Model`.

```csharp
using System.Text.Json;
using Anthropic;
using Anthropic.Helpers.Beta;
using Anthropic.Models.Beta.Messages;
using MessageCreateParams = Anthropic.Models.Beta.Messages.MessageCreateParams;
using InputSchema = Anthropic.Models.Beta.Messages.InputSchema;
using Model = Anthropic.Models.Messages.Model;
```